`enabledInChat` is the field that the alts-brief skill, in Anthropic's Claude for Financial Advisors plugin, tells Claude to read when the `ListConnectors` tool returns entries, in preference to `connected`. An entry showing `connected: true` with `enabledInChat: false` describes a connector that is authenticated but switched off for the current chat. In that case Claude tells the advisor they can enable it there and does not report it as unconnected. If `connected` is missing or `null`, the status is unknown, not disconnected.